**I've built plenty of cursor-based log pollers. Why does mine drop some Security posture activities from the Compliance API when it never skips a page?**

The pages are fine, but forward-only reading is not enough for this activity type. The Activity Feed usually has a 1-minute indexing lag. Any Security posture activity (`org_security_control_attestation_updated`) can become queryable later than that, and when it does, its `created_at` is already in the past.

A poller that resumes from a saved cursor, or that keeps advancing `created_at.gte`, may have moved beyond that timestamp by then and never sees the late activity. Switch to overlapping reads: re-read a fixed 4-hour look-back window on every run, drop activities whose `id` you already stored, and add a daily re-read covering 15 days.